**Running a Managed Agents deployment every weekday morning**

*Do I have to convert my schedule to UTC before sending it? I want a report Monday through Friday mornings, Pacific time.*

You don't. When you call Create Deployment (`POST /v1/deployments`) in the Claude API's Managed Agents beta, the `schedule` object takes a time zone next to the cron string. It has three parts: `"type": "cron"`, an `expression`, and a `timezone` given as an IANA identifier.

```json
"schedule": {
  "type": "cron",
  "expression": "0 9 * * 1-5",
  "timezone": "America/Los_Angeles"
}
```

That is the pairing Anthropic's own example uses for a deployment that compiles yesterday's orders into a report every weekday morning. Expect each run to begin at or shortly after its listed time, because every fire is offset by a small per-schedule jitter.